**Interview practice: explain this cleanup function**

A candidate is shown the ending of Anthropic's Python async tool loop for the Claude Messages API, in which slow calls run in the background. `running` tracks unfinished calls, `packages` maps call IDs to package names, `take_finished(0)` collects finished results without waiting, and `add_results` stores results in the history, `messages`.

```python
def end_running_calls() -> None:
    unsent = take_finished(0)
    stopped_text = (
        "This tool call was stopped before it finished. Its outcome is unknown."
    )
    for tool_use_id in running:
        unsent.append(
            {
                "type": "tool_result",
                "tool_use_id": tool_use_id,
                "content": f"{packages[tool_use_id]}: {stopped_text}",
                "status": "failed",
            }
        )
    running.clear()
    packages.clear()
    stop.set()
    executor.shutdown(wait=False, cancel_futures=True)
    if unsent:
        add_results(unsent)


try:
    run_loop()
finally:
    end_running_calls()
```

**When does it run?** Every time the loop stops. The `finally` clause covers a normal ending, a failed request and an error in the middle of a wait.

**What is it responsible for?** Two jobs. Final results that the loop never delivered are added to `messages`. Each call still running has its work stopped and is ended with a `failed` result in `messages`.

**What would a stopped run of the `web` package record?** A `tool_result` with `"status": "failed"` and the content `web: This tool call was stopped before it finished. Its outcome is unknown.` The text deliberately leaves the outcome open.

**Does Claude receive these results?** Not from this code, which issues no request. The program exits and `messages` is discarded.

**Then who benefits?** An application that resumes the conversation later. It should persist `messages` directly after this function ends the calls, regardless of whether the loop failed.